**Q: I cloned Anthropic's Claude Code Migration Kit and found `prompts/04-translation-kickoff.md`. When do I actually use it?**

A: Use it at Step 3, the translation step, and only after the stress test has been signed off. The kit lives in the GitHub repository anthropics/code-migration-kit-with-claude-code and supplies prompts, templates and scripts for running large-scale language migrations with Claude Code. The prompt's file number and its step number differ: the file is numbered 04, but its "When" line reads "Step 3, after the stress test is signed off." This prompt starts the fan-out in which agents translate the files listed in the migration manifest, so a migration whose stress test still lacks sign-off isn't ready for it.